**Is the MongoDB plugin in the Claude marketplace just an MCP server, or does it come with anything else?**

It comes with more than the server. The MongoDB plugin listed in the Claude plugin marketplace on claude.com bundles two components, an MCP Server and Skills. Its listing names both in its opening line: "Official Claude plugin for MongoDB (MCP Server + Skills)." That same line is also where the plugin is described as the official Claude plugin for MongoDB, so the "official" label is the listing's own wording. Anyone who expected only the MCP Server should know that Skills are part of the same MongoDB plugin.